A voice agent needs a model to serve as its intelligence layer, and on the Vapi platform the customer can make that selection. Two routes, the direct Anthropic API and Amazon Bedrock, give access to Claude Sonnet or Opus for this role, beyond Claude's use inside Vapi's Composer assistant. Across Vapi's enterprise customers, Claude ranked among the most heavily used models, according to the Claude customer case study on Vapi.